**Q: In the Agent SDK workshop's account-intelligence breakout, the prompt already sends the agent to the tickets and playbooks. Isn't the line about interpreting the data redundant?**

That line does a separate job. In Anthropic's Agent SDK workshop (anthropics/agent-sdk-workshop), the starting `SYSTEM_PROMPT` in `config.py` includes "Don't just summarize the data — interpret it." The instructions about interaction history and sales playbooks lead the agent to find the evidence, while the interpret instruction changes what it does with that evidence. For account A-2201, where usage is up 40% quarter over quarter but the executive sponsor is leaving, it makes the agent weigh the sponsor-departure signal against the usage signal instead of listing both neutrally.